Some networks block `api.anthropic.com`. For Claude for Government deployments on such a network, release 2026.10.22.1 introduced an update-check setting that points to releases.claude.com. It requires Claude Desktop at version 1.26832.0 or newer and starts out turned off. Admins find it under Config > Compliance and telemetry, where its name is **Check for updates on releases.claude.com**.